A bicycle designer notices that her folding frame matches four of the five parts listed in a rival's US patent claim, and she asks whether four out of five is enough to be in trouble. The fto-triage skill, which performs freedom-to-operate triage in the ip-legal plugin of Anthropic's claude-for-legal repository, applies the US all-elements rule. As the skill states it, a claim is infringed only if the accused product practices every element of at least one claim. Missing one element literally means no literal infringement of that claim.

Because a single element can decide the literal read, the skill tells Claude to chart every element and skip none. The missing fifth part does not clear her frame, however. Claude separately notes whether a doctrine-of-equivalents read is plausible, and the skill never concludes "no infringement"; attorney review is required.